The `logLevel` client option outranks the `ANTHROPIC_LOG` environment variable in the Anthropic TypeScript SDK. Each one sets the log level, which controls how many messages the SDK shows, and the option passed to the constructor applies whenever both are present. The client below shows all log messages no matter what `ANTHROPIC_LOG` holds. Keep in mind that at the `'debug'` level, sensitive data in request and response bodies might be visible in the logs.

```typescript
const client = new Anthropic({ logLevel: "debug" });
```